**What does `mode=code` actually select in a claude.ai/code/new link? I assumed it was one fixed permission mode.**

It depends on the kind of session. In a `https://claude.ai/code/new` link for the Claude mobile app, `mode=code` picks Accept edits mode for a cloud session (one running on cloud infrastructure) and Manual mode for a Remote Control session (a Claude Code session on your own computer that you drive from the phone). The other value, `mode=plan`, selects Plan mode.

```text
https://claude.ai/code/new?repo=acme/web-gateway&mode=code
```

Two exceptions apply. On some Android accounts, the app ignores `mode=code`. And when the app isn't installed, the link opens in a browser that disregards `mode` altogether.